Dana manages a catering business and spends Monday mornings loading vans. She set her weekly numbers to arrive on a schedule and needs them to be finished when she looks, not waiting on a question she has no time to answer.

The report-pack skill in Anthropic's Small Business plugin covers this with a direct rule: Claude is not to ask the owner anything on a scheduled run. Its reason is that scheduled means the report arrives without the owner in the loop. Each scheduled run repeats the same three steps, which are running the saved pack through the `report-builder` skill, adding context from the `business-pulse` skill, and delivering both as one briefing. There are no questions, no re-confirmation and no further offer to set a schedule. The closing suggestions of next steps appear only on interactive runs, never on scheduled ones.